While reading logs, a video-studio developer named Jonas finds an answer to a rendering call that his worker never sent. An editor had interrupted the agent a moment earlier, and the render is still grinding away.

This is expected in Managed Agents on the Claude API (beta). A custom tool call reaches the client as `BetaManagedAgentsAgentCustomToolUseEvent` on the session event stream, and the server can close that call before the client answers it, for example at an interrupt. A result for the event's id, one that the client did not send, then appears on the thread that made the call. This can happen whether or not the event carried `evaluated_permission`.

From that point the call is over. Jonas's worker should not start the tool, should stop it if it is already running, and should send nothing more for that id.